CCU stands for Claude Consumption Unit, the invoicing unit used on Marketplace Platforms such as Claude Platform on AWS and Claude in Microsoft Foundry. Its only role is invoicing: on those platforms, usage is invoiced in CCUs rather than per MTok (million tokens). The price of one CCU is fixed at $0.01 USD. One hundred CCU therefore represent $1.00 USD of fees owed, calculated at the applicable API prices and after any discounts have been applied.